**Q: Rebalance memo in Claude for Financial Advisors: what's the outline?**

The Rebalance Rationale Memo template in Anthropic's Claude for Financial Advisors plugin has eight headed parts, numbered as follows:

- 1: Client Objective & IPS Reference (IPS means investment policy statement)
- 2: Trigger for Action
- 3: Adjustments & Rationale
- 4: Tax & Cost Considerations
- 5: Alternatives Considered
- 6: Client Restrictions Honored
- 6a: Open Data-Quality Items
- 7: Approval

The numbering stops at 7 even though there are eight parts, because Open Data-Quality Items is labeled 6a and sits between Client Restrictions Honored and Approval. A header line above these parts carries the client or household, the date, the advisor and the "Prepared by" field.